**First step before disabling the built-in `/ship` or `/steward`**

Making room for a custom `/ship` or `/steward` in Claude Code begins with making sure your settings don't disable your own command. Do this ahead of turning off the built-in version and restarting. Look under `skillOverrides` for an entry that switches your command off and delete it. For a custom command named `ship`, that entry would read `"ship": "off"`.